**Q: What parameters does fakechat's `reply` tool accept, and how does an attachment look in the browser?**

In the fakechat plugin for Claude Code, `reply` is the tool that sends a message to the browser UI. It takes `text`, plus two optional parameters. One is `reply_to`, which holds a message ID. The other is `files`, which takes an absolute path and is listed in the plugin's README with a size of 50MB.

An attachment shows up in the UI as `[filename]` under the text of the message. Outbound files are copied to `outbox/` and served over HTTP. Changing a message after it has been sent is the job of the plugin's other tool, `edit_message`, which edits it in place.